When a git hook or credential helper stops finding Claude Code's sign-in tokens or API keys, a change in the 2.1.323 release may explain it. From that version, most of those secrets are withheld from most of the git commands that Claude Code starts internally, and anything running beneath such a command doesn't see them either. The same treatment was applied to the ripgrep that Claude Code runs for itself.